`org_model_default_updated`, `org_model_low_agentic_mode_updated` and `org_model_router_updated` are Compliance API activity types for an administrator's changes to model settings, made for an organization or for a role. The first records a change to the default model setting. The second records efficient mode for unified Chat and Cowork being turned on or off. The third records the model router for unified Chat and Cowork being turned on or off. Each is returned by `GET /v1/compliance/activities`.